Someone who wants a printable diagram of a circuit, whether a simple battery lighting an LED or an Arduino wired to sensors, can describe it in words and have Claude produce the drawing. Parts, values and wires appear in the usual symbols. No testing or safety check is applied to the result, as the plugin's own listing states. The plugin that offers this is Circuit Diagram Maker, found among the plugins in the Claude marketplace.